**Q: So I was about to build a second connector just for the Security posture stuff, and then it hit me that our current one grabs all of `/v1/compliance/activities`. Would I be duplicating work?**

Probably. Security posture activities are part of the Compliance API Activity Feed, under the type `org_security_control_attestation_updated`, and an integration that reads the whole feed already receives them.

Open the connector's request and look for `activity_types[]`. If the parameter is absent, these activities are included. If it lists types and `org_security_control_attestation_updated` isn't among them, the filter leaves these activities out and your connector isn't getting them.

When they are included, spend the effort on two checks: the handler must pass through types and field values it doesn't recognize, and the integration needs the 4-hour and daily 15-day re-reads that catch late activities.